**Q: Our IT team handles single sign-on and the IP allowlist. Which Claude Enterprise custom role permission covers that, and what separates viewing from managing?**

Use the Identity & Access admin permission. At "Can view," a member sees the SSO and SAML configuration, verified domains, domain memberships, the IP allowlist, session settings, group definitions, role definitions, and provisioning settings, all read-only.

At "Can manage," the member can also edit SSO, manage domains, edit the IP allowlist, edit session settings, create and edit groups and roles, and configure provisioning. Be selective with Manage, because someone who can edit roles can expand their own access. At either level, the permission applies only to members whose role is set to "Custom."